A car-wash chain's review-reply drafter, written in TypeScript, runs in two places: a server on Google Cloud and an old machine in the back office. The developer has started writing a separate login routine for each.

Neither routine is needed with Claude Models on Google Cloud (Anthropic managed). The beta SDK client takes its Google access token from Application Default Credentials, so the environment decides which identity is used:

- On Google Cloud, the attached service account is picked up.
- For a key file, `GOOGLE_APPLICATION_CREDENTIALS` points to it.
- Google's Workload Identity Federation and service account impersonation also work, because both go through Application Default Credentials.

```typescript
import { AnthropicGoogleCloud } from "@anthropic-ai/google-cloud-sdk";

const client = new AnthropicGoogleCloud();
```

That one constructor serves both machines once the project and workspace ID are set. Whichever identity makes the calls needs `roles/claude.user` on the project.